Agents using an Amazon test execution platform through the Model Context Protocol (MCP) were unable to investigate failures while a run was still incomplete. The cause was that executing a suite and streaming its logs together required a single hours-long tool call, which either the client or the server would time out. Failure analysis had to wait for the entire suite to finish. This limitation was one of the motivating cases in SEP-1686 (Tasks), created 2025-10-20 and preserved as a historical record of the experimental tasks feature in the `2025-11-25` specification.